**`enduser.id` and `process.owner` in Cowork's OpenTelemetry export**

`enduser.id` is a resource attribute that carries the signed-in user's identity when Cowork exports OpenTelemetry events from a third-party deployment. It stands in for the account attributes `organization.id`, `user.account_uuid`, `user.account_id` and `user.email`, which third-party deployments don't send. `process.owner` is another resource attribute, and it holds the operating-system login name. It is standard OpenTelemetry process metadata and is present on all deployments, first-party and third-party alike.